`--max-budget-usd`, the Claude Code print-mode flag that caps estimated API spend, also acts on subagents when the cap is reached. An attempt to spawn another subagent fails with `Budget limit reached`, and background subagents that are still running are stopped. These enforcement behaviors require Claude Code v2.1.217 or later.

```bash
claude -p --max-budget-usd 5.00 "query"
```

If you return to a conversation with `--continue` or `--resume`, the totals restored from earlier runs don't count toward the cap.